Between appointments, the owner of a physical therapy clinic has only the conversation with Claude open and no time for a spreadsheet. She wants the short version of this period's payroll right there in the chat.

The payroll-prep skill in Anthropic's Small Business plugin defines a chat summary as one of its output formats. It contains four things. The totals block gives the pay period, pay date, people, hours, gross wages and total cash, among other lines. The variance line names the driver of any move over 10% from the prior period. The cash line says how much the run takes and when, with the account balance if cash data is available. The flag count tells her how many problems remain open. For line-by-line detail, the skill has a separate XLSX run sheet output with one row per person per pay type.